SOC 2 Type II, ISO 27001, ISO 42001 and CSA Star are the four compliance needs that Anthropic says its Claude for Nonprofits plans can be configured to meet. Control over who has access to data is supported by the plans' advanced permissions, which come alongside what Anthropic calls enterprise-grade security. Anthropic directs readers who want further detail to trust.anthropic.com.